**Q: Our Claude apps gateway has two Bedrock upstreams, a primary and a backup. I'd like to put the guardrail on the primary only for now and add the backup later. Is that allowed?**

No. The Claude apps gateway accepts `guardrail` on every `bedrock` upstream or on none, and it refuses to start on a mix. The reason is failover, where the gateway moves a request on to the next upstream: with a partial setup, a request could end up at a Bedrock upstream that has no guardrail.

Add the `guardrail` block, with its `id` and `version`, to both Bedrock entries under `upstreams` in `gateway.yaml` in the same change, then restart. The block requires Claude Code v2.1.281 or later on the gateway server.